**Once I start using AskUserQuestion, are plain command arguments basically obsolete?**

No. The interactive-commands reference in the command-development skill, from the plugin-dev plugin of anthropics/claude-plugins-official, ends by keeping a place for each. It says that with AskUserQuestion, the tool through which a Claude Code slash command puts multiple-choice questions to the user, "commands become interactive wizards that guide users through complex decisions while maintaining the clarity that simple arguments provide for straightforward inputs." The wizard style is meant for decisions where the user needs guidance. A straightforward input, such as a file path, a number or a name, is still clearest as an ordinary argument like `$1`.